No deprecation warning remains in the `anthropic` Python SDK 1.x to flag a type check that treats the streaming helper's object as a raw stream. The compatibility shim from 0.x is gone, its `DeprecationWarning` went with it, and the check now simply evaluates to `False`. The affected lines are `isinstance` tests against `anthropic.Stream` or `anthropic.AsyncStream` whose purpose was to match what `client.messages.stream()` hands back.

```python
# x is an object from client.messages.stream()
isinstance(x, anthropic.Stream)  # False on 1.x
```

When moving from 0.x, search for both class names and look at where each tested value comes from.